**Does `restart: always` hammer a failing runner container?**

*I run a Claude Code self-hosted runner with Docker Compose and `restart: always`. If it keeps exiting, won't Docker relaunch it nonstop at full speed? And how would I notice?*

Docker slows down on its own. With `restart: always`, on Docker or Docker Compose, it waits longer before each restart of a container that keeps exiting, up to a ceiling.

To see how many times Docker has restarted the container, replace `<container>` with the container's name and run:

```bash
docker inspect --format '{{.RestartCount}}' <container>
```

A number that keeps climbing means Docker keeps restarting the runner. Read the container logs for a `[runner:fatal]` or `error:` line to see whether it's failing to start. Claude Code self-hosted environments are in public beta on Team and Enterprise plans.